Anyone looking in the Claude plugin marketplace on claude.com for credit-risk calculations will find a plugin with 55 functions. Their coverage runs from scoring and credit default swaps (CDS) to IFRS 9 expected credit loss (ECL), the standardised approach for counterparty credit risk (SA-CCR), the complete XVA set of valuation adjustments, the IRB/SA capital approaches, and the PD/LGD/EAD default parameters. That plugin is named Pyvar Credit Risk.